**Q: If I raise my materiality threshold mid-deal with `/corporate-legal:customize`, the diligence findings I already have get updated to the new cutoff automatically, don't they?**

They don't. An example in the customize skill of the corporate-legal plugin, from Anthropic's anthropics/claude-for-legal repository, illustrates this with a threshold moving from $250K to $500K. After the change, `/diligence-issue-extraction` and `/material-contract-schedule` treat $500K as the cutoff, but earlier results are left alone. The example's wording is: "Existing findings stay as logged; re-run if you want the new threshold applied retroactively." To bring past findings in line with the new threshold, you have to re-run those skills yourself.